**I'm new to MCP. My server offers a few prompt templates, and I may add more while it runs. What do I put in my capabilities?**

Declare the `prompts` field in `ServerCapabilities`, the Model Context Protocol (MCP) object that describes what your server supports. In the 2026-07-28 schema, `prompts` is present if the server offers any prompt templates. Baseline support looks like this:

```json
{
  "prompts": {}
}
```

The field has one optional boolean, `listChanged`, which says whether the server supports notifications for changes to the prompt list. Your set of templates may grow, so if your server supports those notifications, use this form:

```json
{
  "prompts": {
    "listChanged": true
  }
}
```